Fresh from linking GitHub through her terminal, Leila wants Claude to run a dependency check on her web project every week. Her build needs a couple of environment variables, and she doesn't know where to put them.

She used `/web-setup` in the Claude Code CLI. For someone with no cloud environment yet, that command tries to create one named **Default** after sending the GitHub CLI token. A cloud environment is the saved configuration for a Claude Code cloud session's network access and startup steps. The new **Default** has **Limited** network access and no setup script.

Since creation is only attempted, Leila opens the environment selector to check that it exists, then edits it or adds her variables there. With `/web-setup` complete, she can launch cloud sessions from the terminal with `--cloud` and set up the weekly check as a recurring task with `/schedule`.